At an engineering firm, Hannah administers Claude Desktop, which her organization runs on third-party inference. Colleagues want to connect an internal MCP server that signs in through Microsoft Entra ID, but the token request fails with `AADSTS9010010`. The identity team that owns the API's app registration has a long queue, and she would rather not wait for them to change it.

Entra returns that error when the OAuth `resource` value that Claude sends, the full MCP server URL including its path, matches no Application ID URI on the app. The usual fix is registering that URL in Entra. Because her organization runs Claude Desktop on third-party inference, Hannah has an alternative: an administrator can omit the `resource` parameter instead of registering the URL. The option is described for that setup. Elsewhere, the fix is adding the URL under **Expose an API**.